An accountant opens Claude Desktop and sees a notice that her organization's setup uses an outdated setting. She cannot change it herself and wonders what to send to IT.

Claude Desktop v1.40609.0 (2026-08-27) added this warning for configurations using a deprecated field. Each user sees a dismissible notice from September 10, 2026, and once more in the 24 hours before the field stops being accepted. Its Details dialog names each field, its replacement, the cut-off date and what changes then. The Copy report button puts a plain-text summary for administrators on the clipboard, which she can paste into a ticket.

Administrators can set `disableConfigDeprecationWarnings` to hide the first showing, but the final 24-hour reminder still appears. Besides third-party (3P) deployments, the warning also appears on standard deployments whose device-management profile uses such a field.